Nobody at a robotics manufacturer has a full picture of which extensions engineers have added to Claude Enterprise, or which outside tools they have asked to connect. The developer's workaround is a quarterly survey that half the staff ignore.

A Compliance Access Key with the `read:compliance_org_data` scope can replace the survey. Beyond its Compliance API uses, this scope works through Claude's Admin API, where it reads the organization's plugins and plugin marketplaces. That includes members' personal plugins and the files inside them. It also reads the organization's connectors and members' connector requests, which is in beta.

The scope's name suggests organization-level data only, yet these Admin API reads identify individual members. They carry user IDs, and some carry names and email addresses. Whoever holds the key can therefore tie plugins and requests to people, so it belongs in a secrets manager.